`clientInfo` and `clientCapabilities` are separate fields in SEP-2575 (created 2025-06-18), the stateless design for the Model Context Protocol (MCP). `clientInfo` has the type `Implementation` and serves identity and UI purposes; `clientCapabilities` has the type `ClientCapabilities` and serves feature negotiation. The SEP left open whether to fold `clientInfo` into `ClientCapabilities`, keep it as its own per-request `_meta` field, or use another mechanism, such as sending it only via `subscriptions/listen`. After finalization, PR #3002 made `io.modelcontextprotocol/clientInfo` optional request metadata. The current specification is authoritative.